`expires_at` is an optional field, a string or null, in the file metadata that List Files (`GET /v1/files`) returns in the Claude API's beta Files API. As a string, it is an RFC 3339 datetime, such as `"2025-05-15T18:37:24.100435Z"`, marking when the file expires and becomes unavailable for download. A null value means that the file does not expire. For a file uploaded with `expires_in_seconds`, the value is the upload time plus that number of seconds.